Your operator service account keeps a role after you adopt per-customer OAuth access tokens in Claude Platform Linked billing (beta). Three kinds of traffic still go out under it:

* Requests to any endpoint other than `/v1/messages`, `/v1/chat/completions`, `/v1/messages/count_tokens` and the Models endpoints, which are the only ones that accept a customer's token.
* Requests that you pay for yourself.
* Requests that use billable code execution, which can't bill a customer.